**Organization settings > Usage after migrating to Claude Enterprise**

Organization settings > Usage is where admins review per-user spend limits, the spending caps that apply to individual members of a Claude organization. A review there is recommended once a migration from a Team plan to an Enterprise plan is complete, whether it was self-serve or sales-assisted. Go through the limits for all members, and clear or adjust any that are no longer appropriate for the Enterprise plan configuration.